**Q: We build an app that embeds Claude Code. My understanding is that we can turn on `allowManagedModsOnly` ourselves, but a customer's admin can still override us. Have I got that right?**

A: You have. `allowManagedModsOnly` is an option of Claude Code's policy plugin, and Claude Code 2.1.328 added support for apps that embed Claude Code to switch it on. The limit is the one you describe: an admin's managed settings still win. Your app can enable the option, but where an admin's managed settings say otherwise, those settings take precedence over what the embedding app chose.